`You have reached your specified workspace API usage limits` is how a Claude API error message starts when usage has hit a spend limit that was set on a workspace. For other self-set spend limits, the opening words are `You have reached your specified API usage limits`. Both arrive as HTTP 400 with the error type `invalid_request_error`, and the message states when access resumes. Raising the limit or removing it brings access back sooner. Claude Code requests over the Claude Code workspace's limit can get a 429 instead.